**Q: New here. Since Anthropic has all these privacy protections, can I just paste anything into Claude without thinking about it?**

Anthropic advises more care than that. Even with its protections in place, it recommends that Claude Free, Pro and Max users, including people running Claude Code with those accounts, be thoughtful about sharing highly sensitive details. It names four kinds:

- Financial information, such as an SSN, credit card numbers or bank account details
- Health records or medical information
- Passwords or private login credentials
- Confidential business or personal documents

You can also review your privacy and model improvement settings at any time at https://claude.ai/settings/data-privacy-controls.